Independent pharmacies use a vendor's refill-question assistant, and the messages it forwards to Claude contain protected health information (PHI). The vendor already signed a Business Associate Agreement (BAA) with its cloud provider and assumes that clears it to keep retained prompts in its own Google Cloud bucket.

The feature it has in mind is Enterprise Frontier Safeguards (EFS) on Claude models on Google Cloud (Google managed), which is in beta (Preview, in Google Cloud's wording). This traffic doesn't belong there. EFS must not be used for traffic that includes PHI, and a BAA with the cloud provider makes no exception to that rule.

A second check concerns Anthropic directly. If the vendor's company has a BAA with Anthropic, EFS isn't currently available to its organization on this platform at all.